All other `egress.*` settings of a self-hosted Claude Managed Agents server depend on `egress.gateway_enabled` (environment variable `CMA_EGRESS__GATEWAY_ENABLED`). It is `false` by default. Set to `true`, it makes the server work with the egress gateway, through which sandboxes reach allowed public hosts, and accept vault credentials of type `environment_variable`. If another egress setting, for example `egress.gateway_listen`, is set while `egress.gateway_enabled: true` is absent, the server doesn't start.